Token caching and refresh don't have to be hand-written when a Rust application sends its own access tokens, for example to a gateway protected by a company's sign-in. The Claude API client keeps the fetched token and gets a new one ahead of expiry or once a request comes back with a 401. The application supplies only an async function that fetches a token, and in the Anthropic Rust SDK (beta) that function is handed to `credentials()` on `ClientBuilder`.